**I added the `browser` tool to my Claude API request and got a `tool_use` block, but no page was ever opened. Is Anthropic's side broken?**

Nothing is broken; the action is waiting for your code. `browser` is an Anthropic-schema tool, which means Anthropic publishes the schema while your application handles execution. The same holds for `bash` (shell commands), `text_editor` (file edits), `memory` (scratchpad memory) and `computer` (desktop control).

All five follow the execution model of a tool you define yourself. The response carries a `tool_use` block, your code performs the browser action, command, edit or memory operation, and you return a `tool_result` block. The tools Anthropic actually runs are the server tools: `web_search`, `web_fetch`, `code_execution` and `tool_search`.